**Q: Before I plug in my own tools, how can I tell the clock and the time-matters sentence are really reaching every agent?**

Run the smoke test in the Claude Cookbook notebook "Multi-agent teams under latency pressure and budgets". It runs the lead-and-helpers team once, then reads back what the run's own log recorded (Python):

```python
result = await run_team(QUESTION, latency_pressure=True)
print_summary(result)
show_first_prompts(result)
show_clock_lines(result)
show_timeline(result)
```

`print_summary` prints the answer and each agent's tool calls. `show_first_prompts` shows the first message that the lead and the first helper received, with the clock line after it. `show_clock_lines` lists the clock lines each agent saw. `show_timeline` shows when helpers were spawned, when each reported and when the answer came, against the budget if there is one. With `TASK_TOOLS` empty, the team works from the model's own knowledge; this is a wiring check, not an example task.